Finding out where a given hook can be edited became more direct in Claude Code 2.1.281. Before that release, a hook's detail screen pointed at settings.json every time. It now names the kind of hook and gives the place where that hook is changed. Users see this information on the per-hook detail screen inside the `/hooks` command.